Each time a producer at a podcast network signs in again to a tool that Claude reaches from Slack, the team's alert bot posts two messages: "new login added" and "login removed." People assume a colleague is tampering with the setup.

That pair is how Claude Tag records one particular case. When a sign-in replaces the secret of an `mcp_oauth` credential, the Activity Feed records that one credential was created and another was deleted. The feed's names for adding and deleting a credential are `ccr_agent_proxy_credential_created` and `ccr_agent_proxy_credential_deleted`.

Other replacements look different. A sign-in for an `oauth2_authorization_code` credential records `ccr_agent_proxy_credential_rotated`, and a request to the Claude Tag API (beta, Claude Enterprise organizations only) records `ccr_agent_proxy_credential_updated`. The bot should therefore treat a created-and-deleted pair on `mcp_oauth` credentials as a possible fresh sign-in rather than always announcing a lost connection.